**When to ask the account team for access to MCP tunnels**

Requesting MCP tunnel access from your Anthropic account team is the last step, after three checks pass: Owner role, Enterprise plan, and the absence of a compliance configuration that rules out tunnels. The symptom that prompts these checks is a claude.ai **Organization settings** area without a **Tunnels** page, or a link to it that opens different settings. Seeing the page with only archive and revoke actions is a separate case, and it's normal for an organization that no longer has the use of tunnels.